`admin-ip-allowlist-2026-10-22` is the beta header value for the IP allowlist endpoints of the Claude Admin API. Each request has to carry it in `anthropic-beta`, along with the `anthropic-version` header:

```
anthropic-beta: admin-ip-allowlist-2026-10-22
```

Developers who use the Anthropic SDK or the `ant` CLI do not need to add the beta header themselves, because those tools send it.